Students type homework questions into a math tutoring app all evening, one after another. Wrong answers are costly, so the developer plans to have every reply graded, either by a second agent or by a loop in her backend that asks again and compares.

On Claude Managed Agents (beta), the fitting kickoff is a plain `user.message` event. That applies to conversational sessions and to agents that answer a stream of questions or requests, including Q&A, support and solver agents.

An outcome, the rubric-graded revise loop started by `user.define_outcome`, is meant for a session whose job is one deliverable. A tutoring reply is an answer in a stream, so it gets no outcome. It also gets no checker agent and no client re-check loop. This guidance holds however much accuracy matters, so her backend sends each student question as a `user.message`.